The routing reference "Interview Answer: Routing with zoom-general", in the partner-built Zoom plugin for Claude (GitHub repository anthropics/knowledge-work-plugins), opens its short answer with two steps. Step one is to classify the query in the `zoom-general` skill along three dimensions: product intent, platform and integration pattern. Step two is to route the query to the minimum specialized skills, so that only the skills the query needs are brought in.